**Exercise: find the error in five statements about Claude API data retention**

Each statement below is wrong. ZDR stands for zero data retention, PHI for protected health information, and BAA for Business Associate Agreement.

**1. "Thirty-day retention on the default workspace affects only developers who selected that workspace."**
It reaches further. When an app lets someone sign in with a Claude Console account without picking a workspace, that person's requests fall back to the default workspace and are retained too. Enabling retention on another workspace leaves them out.

**2. "The Console says the default workspace's retention is managed at the organization level, so we can't enable retention for Claude Opus 5.6."**
A Legacy ZDR organization that sees this message enables 30-day retention on a different workspace.

**3. "A feature that is ZDR eligible is covered by our BAA."**
The web fetch tool disproves this: it is "Yes" for ZDR, "No" for HIPAA, and not covered according to the HIPAA Implementation Guide. A ZDR arrangement won't block it, so a successful call proves nothing. Consult the guide as well as the eligibility tables before sending PHI.

**4. "With HIPAA readiness on, the API rejects anything ineligible."**
A `400` error is possible but not dependable, unless the feature's Details entry says otherwise. The organization itself must keep PHI away from features marked "No" for HIPAA.

**5. "Under Enterprise Frontier Safeguards (EFS) ZDR, nothing is stored anywhere, on any platform, from the day we sign up."**
EFS ZDR, which is in beta, begins to apply when your setup takes effect. Its feature ratings cover `api.anthropic.com` alone. "Not stored" refers to Anthropic, and Sealed Safety Data goes to your own storage.